`query`, `body` and `headers` are request options, passed as the last argument of a method call in the Anthropic TypeScript SDK. `query` replaces any query parameters the method sends, so repeat the ones you still need. `body` replaces the entire request body; on `client.messages.create()` that removes `model` and `messages`. `headers` is the option for adding headers.

```typescript
await client.messages.batches.retrieve(id, {}, { query: { baz: "value" } });
```